**Zoom Electron Meeting SDK call sequence, init to exit?**

The Meeting SDK skill in the Zoom plugin for Claude gives eight stages for an Electron app, in this order:

```text
Electron App
  -> initSDK
  -> authWithJwt
  -> create/get meeting service
  -> joinMeeting/startMeeting
  -> subscribe callbacks
  -> apply controller actions
  -> leaveMeeting
  -> cleanup
```

The app begins with `initSDK` and authenticates with `authWithJwt`. It then creates or gets the meeting service and calls `joinMeeting` or `startMeeting`. Callbacks are subscribed after that, and controller actions are applied once the subscriptions are in place. The sequence closes with `leaveMeeting`, followed by cleanup as a separate last stage.